The Claude for Microsoft 365 controls in the Claude Enterprise security center cover four areas, as listed in Anthropic's December 16, 2026 Claude changelog entry. The first is who has access to Claude for Microsoft 365. The second is whether Claude can work across Office apps. The remaining two are code execution and Microsoft Purview sensitivity labels. Admins reach these controls through Organization settings > Security posture.